A craft brewery's ordering assistant sends distributor emails to Claude through `/v1/messages`, and the company has an agreement under which Anthropic does not keep those prompts or replies. The developer now wants Claude to run calculations with code execution and assumes that anything sent to the same endpoint is treated alike.

That agreement is legacy zero data retention (Legacy ZDR): Anthropic does not store prompts or responses at rest after the API response is returned, except where needed to comply with law or combat misuse. It applies to the Claude Messages API and Token Counting API only for features that Anthropic's feature eligibility table lists as eligible. Code execution uses `/v1/messages` but is marked "No" there, so it is not covered. The developer should look up each feature in the table before adding it, because the endpoint alone does not decide coverage.